**Q: Planning on-call duties. Do I have to renew the proxy certificate for our Claude Enterprise MCP tunnel by hand?**

Scheduled runs of the `setup` component take care of that renewal: they renew the server certificate used by the proxy, `mcp-proxy`. Expiry still belongs in your plan, because you should track the expiry dates of the tunnel's tokens and certificates.

Four items make up what are called the tunnel credentials:

- the connect token, used by `tunnel-client` to connect to Anthropic
- the setup token, used by `setup` to add the certificate authority (CA) to the tunnel
- the CA
- the server certificate that the CA signs